# Chat window requirements for an assistant with background jobs

These requirements are for a chat product built on async tools in the Claude Messages API, with `claude-opus-5-6` as the model. With async tools, the backend answers a slow call with `status: "running"` and sends the outcome later. Claude calls the `wait` tool when it has nothing else to do or say, and the backend holds that call unanswered.

**Progress display.** The window must not rely on Claude's words before a `wait` call. That text doesn't always come through as a `text` block. The backend tracks running calls anyway, so it can supply the job indicator.

**User types during a held wait.** The backend stops holding, answers the wait call and puts the user's text last in the same message. If a job stays running, it follows Anthropic's recommendation and extends the wait answer's `content` with a space and this passage:

```text
If a message from the user follows that you have not answered and it needs a tool call, make that call now. Otherwise write your reply in a response with no call, even if you can only say that the work is still running. Do not call wait in that response.
```

After a 40-second hold with no late result, the `content` therefore starts with `No news. The wait ended after 40 seconds.` and the passage follows.

**User types while Claude calls other tools.** No wait call is there to answer, so the passage has nowhere to go, and Claude's reply often never gets to the backend. A message that isn't urgent is shown as queued and kept until Claude either calls only `wait` or ends its turn.